**Nobody disabled or deleted anything, but our key service had an incident. Does Claude fall back to some cached copy of our key until it's fixed?**

Anthropic keeps no copy of a customer-managed encryption key (CMEK); the key lives in your key management service (KMS). A KMS outage is one example of an event that can stop Anthropic from reaching it. When that happens, requests that store data under your key might still succeed for up to 1 hour. Success in that hour isn't guaranteed. After it, those requests fail until Anthropic can reach the key again. On the Messages API the failures are 503 errors with the code `cmek_key_unreachable`, which you can retry.